**I've always dumped refusals into the error log next to the timeouts, since neither gives me a usable answer. Is that still the right call for an eval of a Claude app?**

No. A refusal is a graded outcome, not an error, so it doesn't belong with timeouts and harness failures. Record refusals as their own metric. The reason is that a case can score zero in two different ways: the model declined (a refusal-zero), or the model tried and got it wrong (a capability-zero). Adding them together hides which one you are looking at. Two prompts could each show ten zeros while one has ten wrong answers and the other has ten refusals, and only a separate refusal metric shows the difference.